**Q: Can I skip or rush the field descriptions in my schema for the Claude Cookbook moderation pipeline? They're only comments for developers, aren't they?**

They are working parts of the pipeline. In the Claude Cookbook guide "Content policy enforcement with Claude", each description in the extraction schema (the typed fields that can be known about content) is read at two stages. At runtime, Claude follows it as the instruction for extracting that field from a piece of content. When a policy changes, the compiler, the stage where Claude turns clauses into JSON rules, reads it to work out which field a clause maps to. Write each description as if you were briefing a careful human reviewer on what a field such as `health_claim_present` means.